**Q: If my Claude agent has lots of Skills available, won't all those instructions eat up the context?**

They won't, because Skills load progressively. A Skill is a folder of instructions, scripts, and resources centered on a `SKILL.md` file, but the whole thing does not enter context at startup. At first, only each Skill's name and description are loaded.

The full Skill comes into context later, and only when the agent decides that it is relevant to the task. Suppose a status report Skill and a review checklist Skill are both available and the user asks for a status report. The agent can load the report Skill in full while the checklist stays at its name and description. Context remains lean this way even with many Skills on hand.